An engineer at an e-commerce search vendor administers the organization where staff use Claude. Customers already have Enterprise Frontier Safeguards (EFS), the beta feature on Claude Platform, so she assumes she can connect the staff organization on her own.

Her role isn't enough for that step. The staff organization is called the internal organization, and linking it requires being an admin of the organization that carries customers' traffic and of every organization linked to it. The fact that customers already have EFS doesn't relax this requirement.

As an admin of only the internal organization, she asks a colleague who is an admin of both organizations to link it. Once that colleague has made the link, she can set up EFS herself in the Claude Console.